**Should an empty file list right after `session.status_idle` fail my pipeline? I treat it as "the Claude Managed Agents agent produced nothing."**

Not on the first attempt. Managed Agents has a brief indexing lag, about 1-3 seconds, between the `session.status_idle` event and the moment output files from `/mnt/session/outputs/` appear in `files.list`. Retry once or twice before you conclude that nothing was written. With the Anthropic Python SDK's beta API:

```python
import time

for attempt in range(3):
    files = client.beta.files.list(
        scope_id=session.id,
        betas=["managed-agents-2026-04-01"],
    )
    outputs = [f for f in files.data if f.downloadable]
    if outputs or attempt == 2:
        break
    time.sleep(2)
```

The loop makes one call plus up to two retries. It tests the downloadable entries because the list also holds any files you mounted.